The saved time of Claude's authorization request, which your server records in the browser session along with the request, decides whether a redirect is still allowed. In sign-up from a connector, within the signing in with Claude beta, a request saved more than 30 minutes before the redirect can't be completed that way, because Claude refuses the redirect. Skip it, and ask the person to go back to Claude and connect again.